**Q: In the insurance example from Anthropic's Code Modernization Playbook, the team started by having Claude translate the C files into Java, right?**

A: No, translation was not the first step. In that sample scenario for language migration, an unnamed insurance company used Claude Code to migrate its C-based claims processing system to Java, and the team began by having Claude analyze the existing architecture. Claude created detailed diagrams, and those diagrams revealed hidden dependencies and business logic. The playbook labels the account a "Sample Scenario" and names neither the insurer nor the Claude model version that was used.